A design student's instructor returned her usability report with two comments: "Is this what you saw or what you think?" and "How many?" She is unsure how to tell the difference in her own sentences.

Worked examples appear in the research-synthesis skill of the Design plugin, in Anthropic's anthropics/knowledge-work-plugins repository. The skill says that "5 of 8 users clicked the wrong button" is an observation, while "The button placement is confusing" is an interpretation. The first sentence reports an event that was counted, and the second offers an explanation for it. The skill advises keeping the two kinds of statement separate.

Her instructor's other comment matches the skill's advice to quantify where possible. Its example notes that "Most users" is vague while "7 of 10 users" is specific. She can sort each sentence into one kind or the other and swap loose quantities for counts.